The head of IT at a regional school district oversees a helpdesk that fields questions from teachers and staff. She is mapping which tools belong in her team's AI-assisted routine and wants one whose stated role is keeping track of how the helpdesk performs.

Unthread's entry in the Claude marketplace pitches it for that role. The listing calls Unthread "a support intelligence layer that helps you stay on top of your helpdesk's performance" and invites users to make it "a native part of your AI workflow." That description is the listing's own claim. In practical terms, the listing ties it to searching conversations, monitoring SLAs (service level agreements) and analyzing support metrics from within Claude. The plugin is added from claude.com/marketplace/plugins/unthread.